**Does GoodMem only work with OpenAI models?**

It does not. OpenAI is one of several providers that the GoodMem plugin supports. Its listing in the Claude plugin marketplace says supported providers include OpenAI, Cohere, Voyage, Google, Jina, Anthropic and Mistral, for embeddings, language models and rerankers. Those three categories match the plugin's built-in registry of 79 models, which holds 29 embedders, 34 LLMs and 16 rerankers. The GoodMem listing gives the seven providers as one group for all three categories and does not break down which provider serves which kind of model.